Luis, a sysadmin at a logistics company, has made a GitLab.com service account for Claude. He now needs its credential and is not sure where to generate it or what it should look like.

Claude Tag's GitLab connector takes a personal access token belonging to Claude's dedicated GitLab account, and where the token is created depends on the account type. For a GitLab.com service account like the one Luis made, the token is created from the group's service account settings or through the API. For a regular bot user, the admin signs in as that user and creates the token from its profile.

The token starts with `glpat-`, which lets Luis check that he copied the right string. GitLab shows it only at creation, so he stores it before pasting it into **Claude's personal access token** in the Claude Tag settings.